**Briefing: helping a developer upgrade a native Zoom SDK**

*Where the guidance lives.* The partner-built Zoom plugin in Anthropic's knowledge-work-plugins GitHub repository keeps its SDK Upgrade Guide at `skills/general/references/sdk-upgrade-guide.md`. That file covers version policy and upgrade procedures for the Zoom Meeting SDK and Video SDK. When a customer is upgrading from an older version to the latest, the guide refers to `sdk-upgrade-workflow.md`, which it describes as a changelog + RSS, version-by-version migration workflow.

*Preparation.* Four steps come before the upgrade itself, in the guide's order:
1. Read the changelog for the target version.
2. Note breaking changes and deprecations.
3. Test in a development environment.
4. Plan migration for deprecated APIs.

*If a changelog link fails.* The guide addresses LLMs and agents directly on this point. Zoom occasionally restructures its documentation, so changelog URLs such as https://developers.zoom.us/changelog/ may return 404 or move. In that case the agent should perform a web search for "zoom developer changelog" or "zoom sdk changelog" to find the current location.

*The native upgrade.* For native SDKs, the guide has the developer download the new SDK from the Zoom Marketplace (marketplace.zoom.us), which requires signing in. The downloaded files replace the SDK files in the project. Linker or framework settings are updated if needed, and the project is then rebuilt.